**I'm sketching a RAG app on top of Claude, and I assumed I'd have to re-chunk and re-embed my whole document every time someone asks a question. Is that how it works?**

No. A retrieval-augmented generation (RAG) pipeline splits into two phases. Chunking the source document, generating embeddings (numerical representations) for the chunks, and storing them in a vector database are preprocessing steps. You do them ahead of time, before any user submits a query, and then the system waits.

Once a query arrives, the remaining work runs: the application embeds the query, searches the vector database for the closest stored embedding, and builds the prompt for Claude from the question and the retrieved chunk. That second phase is the part that happens each time a user submits a query.